**Am I right that Windows-MCP can open programs and act like a user at the desktop?**

Yes. The Claude marketplace listing for Windows-MCP, an MCP server that lets Claude interact with the Windows operating system, covers this under a feature it titles "Seamless Windows Integration". By that description, Windows-MCP interacts natively with Windows user interface elements. It also opens applications, controls windows and simulates user input. The listing adds "and more" after these items, so they are a sample of what the integration covers. Its tool list includes names that match this work, such as App, Click, Type, Scroll and Move.